`\\wsl$\<distro>` and `\\wsl.localhost\<distro>` are the UNC paths of a Windows Subsystem for Linux (WSL) distribution, where `<distro>` stands for the distribution's name. To attach files inside WSL as a workspace folder in Claude Desktop on third-party (3P), map either path to a drive letter and attach the mapped drive. Raw UNC paths are not supported. The alternative is to copy the files to a local Windows folder.